Picking a response back up after it hit `max_tokens` or the server timeout comes without the API's retry of refusals on another model: the resuming request runs no fallback at all. Where a fallback model does step in, it restarts the text that was interrupted. Both behaviors describe the pairing of Resumable Messages with server-side fallback, a beta feature of the Claude Messages API.